**I'm writing a shared pom template for our teams. Today they need the MCP helpers for Claude, later maybe a different add-on. What should the block look like, and which part changes?**

Put two `<dependency>` entries in the template, both under groupId `com.anthropic` and both at the same version. For the Anthropic Java SDK's client-side MCP helpers, those entries are `anthropic-java` and `anthropic-java-mcp`:

```xml
<dependency>
    <groupId>com.anthropic</groupId>
    <artifactId>anthropic-java</artifactId>
    <version>3.27.0</version>
</dependency>
<dependency>
    <groupId>com.anthropic</groupId>
    <artifactId>anthropic-java-mcp</artifactId>
    <version>3.27.0</version>
</dependency>
```

The part that changes is the second `artifactId`. A team that needs another add-on, such as a cloud platform integration, replaces `anthropic-java-mcp` with that add-on's artifact name. The first entry stays in every case, since `anthropic-java` provides `AnthropicOkHttpClient`, and the two version numbers stay equal.